**A status script counts one job twice**

Tomás maintains a small script that shows how many Claude Code jobs are running on his laptop. It reads this output:

```bash
claude agents --json
```

After he pressed `←` to send a named conversation to the background, the script sometimes reported two entries with the same name, and he added code to throw one away.

The duplicate was a known problem with background sessions, which are full Claude Code conversations that keep running with no terminal attached and are managed in agent view (in research preview). Before v2.1.246, the terminal in which `←` was pressed could appear in `claude agents --json` as a second session under the same name. Claude Code v2.1.246 fixed this, so backgrounding a named session listed it once. With that release or a newer one, Tomás no longer needs his workaround for this extra entry.